# Design note: a workspace coverage report for federation rules

**Goal.** Produce a table showing, for each federation rule in an organization, the workspaces where it is enabled. The data comes from the Claude API endpoint List Federation Rule Workspaces (`GET /v1/organizations/federation_rules/{federation_rule_id}/workspaces`), called with an OAuth access token that has the `org:admin` scope.

**Decision 1: one request per rule, with no cursor state.** The endpoint defines an optional `page` query parameter, a string described as the opaque cursor from a previous response's `next_page`. Sending it has no effect, and `next_page` always comes back `null`, so the report neither stores nor sends cursors.

**Decision 2: columns follow the response items.** In the example 200 response, each element of `data` carries `workspace_id`, `workspace_name`, `federation_rule_id`, `created_by_actor_id` and `created_at`, the last being a timestamp such as `2024-10-30T23:58:27.427722Z`. These five become columns. The sixth field, `type`, reads `"federation_rule_workspace"` and is left out of the table.

**Decision 3: send the version header.** `anthropic-version` is an optional string header on this endpoint. The report sets it explicitly, using the value from the example request:

```
anthropic-version: 2026-10-21
```

**Decision 4: add two rule-level columns.** The endpoint's list is limited to explicit per-workspace enablements, so it cannot describe every rule's reach. For rules that use `applies_to_all_workspaces` or a legacy single `workspace_id`, the report reads those fields from the federation rule and prints them beside the list. Without these columns, such rules could appear to cover fewer workspaces than they do.